A travel startup's itinerary builder runs on Claude Managed Agents. The product designer asked for a side panel that shows customers the agent's reasoning as it weighs flights and hotels. The developer wired the panel to the session event whose name looked right, and the panel stays blank through every test trip.

That event is `agent.thinking`, and the blank panel is expected. In a Managed Agents session, `agent.thinking` signals progress and carries no thinking text, so an app can't read or display Claude's reasoning from it. The agent also has no `thinking` field where a `display` value could be set, because Managed Agents sets the thinking configuration.

A progress signal suits a status indicator. The developer can replace the panel with a spinner or a fixed label such as "Planning your trip" and show it when `agent.thinking` arrives.